**Self-test: Anthropic Java SDK releases from March to July 2026**

**Question 1.** A colleague says the advisor tool was added in 2.23.0, and another says 2.24.0. Who is right?

*Answer.* Both are. The two versions were released on 2026-04-09, and each listed the advisor tool, in beta, as an addition.

**Question 2.** Which came first, the `errorType()` method or structured `stop_details`?

*Answer.* The method came first, by one day. Version 2.19.0 (2026-03-31) added `errorType()` to `AnthropicServiceException`, and version 2.20.0 (2026-04-01) added structured `stop_details` to message responses. The first sits on an exception and the second on a response. On beta messages, version 3.27.0 (2026-12-22) later turned `stop_details` into a union, so its type has to be checked before a refusal's fields are read.

**Question 3.** An application needs fallbacks on refusal, but its API provider does not support server-side fallbacks. What did the SDK add for this case?

*Answer.* Version 2.39.0 (2026-06-09) added client-side fallbacks middleware for API providers that do not support server-side fallbacks. The same release added claude-mythos-5 and claude-fable-5, with support for server-side fallbacks on refusal.

**Question 4.** A Claude Managed Agents project wants model effort and initial session events. Which release added them, and what else did it include?

*Answer.* Version 2.50.0 (2026-07-22) added Managed Agents model effort and initial session events, and threads delta streaming came with them.

**Question 5.** Which of the features above does a project pinned to 2.24.0 have?

*Answer.* It has `errorType()`, structured `stop_details` and the beta advisor tool. It predates the fallback support of 2.39.0 and the Managed Agents additions of 2.50.0.